**Task direction versus user approval between Claude Code agents**

User approval cannot come from another agent in Claude Code, and that rule stayed in place when version 2.1.198 adjusted how agents communicate. What changed was ordinary instruction. When an agent launches another one and then sends it a message, the receiving agent handles the message as normal direction for its task. The agents on the receiving end are Claude Code's subagents.